**Does each tool search add its own charge?**

*I expected tool search to be counted per call because it's a server-side tool, so I budgeted a line item for the number of searches. Is that right for the Claude API?*

No. The tool search tool, which loads deferred tool definitions on demand, has no separate metering as a server tool. You won't find a field for it in the response's `usage.server_tool_use` object. What gets counted is the definitions themselves: once a search loads a tool into context, that definition counts as input tokens, exactly as any other tool definition does. Drop the per-search line item and estimate from the size and number of the definitions your searches load.